To peek at what Claude's reply really contains, the developer of a karaoke playlist suggester sends each request a second time with a hand-written HTTP call and parses the JSON himself. The Anthropic Java SDK already gives access to raw JSON on the response object, in two ways.

For undocumented properties, `_additionalProperties()` returns a `Map<String, JsonValue>`, and `get(...)` looks one up by name. For a property's raw value, the method with an underscore prefix returns a `JsonField`; `_id()` gives a `JsonField<String>`.

```java
import com.anthropic.core.JsonField;
import com.anthropic.core.JsonValue;
import com.anthropic.models.messages.Message;
import java.util.Map;

Message message = client.messages().create(params);

Map<String, JsonValue> additionalProperties = message._additionalProperties();
JsonValue secretPropertyValue = additionalProperties.get("secretProperty");

JsonField<String> id = message._id();
```

In this code, `client` is an `AnthropicClient`, `params` is a `MessageCreateParams`, and `secretProperty` stands for the undocumented name. One request now serves both purposes.